# Logbook: four runs of a Safety Cases poller, annotated

This illustration follows a job that polls Anthropic's Safety Cases API (beta, part of the Compliance API). A Safety Case is flagged activity that needs the organization's response, and a Safety Notice is a message from Anthropic about such cases or the organization.

**Run 1.** No timestamp is stored yet, so the job omits `updated_at[gte]`. It reads every page, saves the largest `updated_at`, and throws away the `next_page` values it used. Those values are valid only inside one list result, and the API answers 400 to one whose filters or order differ. The next run will have a different filter.

**Run 2.** The job sends the saved time as `updated_at[gte]`. A Safety Case from run 1 comes back unchanged. That is expected: results reach slightly earlier than the time sent. The job updates its record by `id`.

**Run 3.** The same Safety Case returns, because a Safety Notice has named it. The job also polls `GET /v1/compliance/review/notices`, with a different marker: `created_at[gte]` and `order=asc`, storing the largest `created_at`. Notices are never modified, and they offer no `updated_at` or `order_by`. One notice in the results was already stored, and matching on `id` absorbs the repeat.

**Run 4.** The Safety Case appears once more, now closed, and the record is overwritten.

**What a `created_at` filter would have done.** `updated_at[gte]` brings back anything that opened, closed or got a Safety Notice since the given time. Filtering Safety Cases on `created_at` would have missed the changes in runs 3 and 4, since both came after the first read. Such a filter can also miss a new Safety Case altogether.